**`--app-info` exit codes and `resourceError` (MCP Inspector CLI)**

`--app-info`, the MCP Inspector CLI flag that checks whether a tool ships an MCP App UI without calling it, signals its outcome through the exit code. A tool with an app exits `0`, a tool with no app exits `2`, and a missing tool exits `5`, so a typo isn't mistaken for "no app". A probe failure, such as an unreadable UI resource or a malformed `resourceUri`, is reported in a `resourceError` field. The run doesn't abort, so one bad tool never kills a whole listing.